A customer-owned Amazon S3 bucket with `status.type` `draining` in the Admin API may or may not have a delete underway. In the Enterprise Frontier Safeguards beta, the field `removal_started` settles the question: it reads `true` once the delete has begun. Anthropic is then finishing the delete, and the storage destination is unavailable for use. The Claude Console shows such a destination as **Deleting**.